Passing a full conversation history back to the Claude API, old thinking blocks included, requires no cleanup code on certain models. Each turn's thinking is generated in the output but is not carried forward as input to later turns, leaving token capacity for the conversation's content. This applies to Sonnet models earlier than Claude Sonnet 4.6, Opus models earlier than Claude Opus 4.5, and Haiku models up to and including Claude Haiku 4.5. The behavior is the API's automatic stripping of previous thinking blocks.